**How big can the default Claude Code managed settings document be, and how is the size counted? Ours is pretty-printed and has some non-English text.**

The cap is 1 MiB for the `settings` document you send to `POST /v1/organizations/claude_code/managed_settings/rbac_group_default`. Size is measured on the compact JSON form of the document, with non-ASCII characters written as Unicode escapes.

For your file, that means the size on disk is not the number that matters. Indentation and line breaks from pretty-printing are not part of compact JSON, while each non-ASCII character is counted in its escaped form. To check before sending, serialize the document compactly with non-ASCII characters escaped and measure the result. The endpoint belongs to the Claude Code Managed Settings API, in beta for Claude Enterprise organizations only.